# Code review: a Python script that summarizes `claude plugin eval` results

A teammate submitted this CI script for Claude Code plugin evals:

```python
import json

r = json.load(open("results.json"))
print(r["aggregates"]["overallScore"])
for c in r["cases"]:
    print(c["name"], c["aggregates"]["score"], c["aggregates"]["delta"])
```

**The input is right.** `results.json` comes from `--json results.json` and is the same `schemaVersion: 1` document as `aggregate-result.json`. Reading only named keys is also good, since later Claude Code versions can add fields that scripts should ignore.

**`delta` can be missing.** `cases[].aggregates.delta` is the with-arm (plugin loaded) score minus the without-arm (baseline) score. It is omitted if the case ran a single arm or the arms aren't comparable, so indexing it can raise `KeyError`. The neighboring `score` is the mean with-arm run score.

**Unfinished suites look complete.** When the suite didn't finish, `partial` is `true` and `partialReason` is `cost_ceiling`, `interrupted` or `auth_failed`. Such results belong outside trend charts.

**Skipped judges go unnoticed.** A run with `skippedPaidGraders` set to `true` had its judge graders skipped by the cost ceiling, so its score isn't comparable.

**The summary is thin.** `overallScore` is the mean case score. Print `casesPassed` (cases at or above `--threshold`) and `casesTotal` too, plus `meanDelta`, the mean `Δ` across cases under the two-arm mode.

Revised version:

```python
import json

r = json.load(open("results.json"))
if r.get("partial"):
    print("partial:", r.get("partialReason"))
a = r["aggregates"]
print(a["overallScore"], a["casesPassed"], a["casesTotal"], a.get("meanDelta"))
for c in r["cases"]:
    skipped = any(run.get("skippedPaidGraders") for run in c["arms"]["with"])
    print(c["name"], c["aggregates"]["score"],
          c["aggregates"].get("delta"), "not comparable" if skipped else "")
```